# Claude Code: questions about who decides what

**What is an "agentic harness"?**
It is the layer that surrounds a model, giving it tools and managing the context it sees. Claude Code is that layer. The agentic loop, in which Claude gathers context, takes action and verifies results, runs on two components: models do the reasoning and tools carry out the actions.

**What does the model contribute?**
Claude Code relies on Claude models to make sense of code and reason about the task. Code in any language is readable to Claude, which can work out how components connect and what needs to change. Faced with a complex task, it splits the work into steps, carries them out and adjusts according to what it learns.

**Does every request follow the same path?**
No. The loop adapts to what is asked:

- A question about the codebase might need nothing beyond context gathering.
- A bug fix passes through all three phases repeatedly.
- A refactor might call for extensive verification.

Claude settles what each step requires using what the previous step taught it. It can chain dozens of actions this way, correcting course as it goes.

**Can Claude Code do more than its built-in tools allow?**
Yes, through extensions layered on top of the core loop. Hooks automate workflows, and subagents take on offloaded tasks. MCP provides connections to external services, while skills extend what Claude knows. For interacting with a browser, the extension to configure is Claude in Chrome.